**Q: I'm in IT and we're deploying Claude company-wide. I assumed Claude Academy was only for end users learning to prompt. Is there anything for administrators?**

There is. Claude Academy has material specifically for admins and IT staff who are rolling Claude out to an organization. Its admin guides cover three areas: identity, governance, and enablement.

Claude Academy also lists a tutorial titled "Claude Enterprise Administrator Guide," which takes 20 minutes. For a company-wide deployment, start with the admin and IT guides on those three areas, and set aside the 20 minutes for the Enterprise administrator tutorial.